Switching to a certificate authority (CA) that setup added is a three-step repair for MCP tunnels in Claude Enterprise, on Helm or Docker Compose. First, serve the new certificate. Second, check the new CA by comparing its fingerprint and testing the tunnel with a tool call. Third, revoke the old CA and the setup token. The steps run in that order. Research preview tunnels in claude.ai follow them only on release 3.0.0 or later.